A parking-garage operator's help bot records its Claude calls in a text file on the server, and every redeploy wipes the file. When a manager asks how weekend usage compares with weekdays, the developer has two days of history to show.

The bot runs on Claude in Amazon Bedrock (the `bedrock-mantle` endpoint), which emits logs to two AWS services, CloudWatch and CloudTrail. The developer can monitor usage there instead of depending on a file that disappears.

The length of the history matters too. Anthropic recommends retaining activity logs on at least a 30-day rolling basis, meaning that the most recent 30 days or more are always on hand. The recommendation has two purposes: understanding usage patterns, such as the manager's weekend question, and investigating potential issues. Thirty days is the recommended minimum, so a longer window also satisfies it.